Mistakes from manual data entry, a task only one employee understands, a process that handles 50 clients but breaks at 100, and a scramble before every board meeting are all workflow problems worth reporting to Claude. They concern quality, trapped knowledge, scaling and stress, and describing them in Claude.ai leads to better solutions than discussing speed alone. Claude Academy's workflow improvement planner names this advice "Think beyond time savings."